**I keep seeing `run_tools_eagerly=True` in Claude browser and computer toolset samples. What's it for?**

It lets a tool call begin before Claude's response has finished. The examples for the beta browser and computer toolsets pair it with streaming on the SDK's tool runner, the helper that runs the agentic loop. In Python the two arguments to `client.beta.messages.tool_runner` are:

```python
stream=True,
run_tools_eagerly=True,  # so a call can start before the response ends
```

The TypeScript equivalents passed to `client.beta.messages.toolRunner` are `stream: true` and `runToolsEagerly: true`. Don't read it as a parallelism switch, because calls on a single browser or computer toolset still run one at a time.